A student automating a drawing program first wrote a mouse-only driver, and it ran without ever pausing for permission. After he added keyboard typing, the same setup no longer satisfied the constructor.

Both behaviours follow from the `confirm` option of the beta computer toolset in the Anthropic TypeScript SDK, `computer_toolset_20260801`. `confirm` is the approval callback asked before each call. Without one, nothing is asked, and that includes clicks. The `BetaAbstractComputerToolset20260801` constructor requires a `confirm` while the `type`, `key` or `hold_key` tool is enabled. He passes a callback when creating his subclass, `MyDesktop`, alongside the `backend` that reaches his desktop:

```ts
const desktop = new MyDesktop(backend, { confirm });
```

Only a result of `true` approves a call. His mouse-only version was not free of key presses either, because the `text` of a click, scroll or drag still reaches the driver.